**Q: Can MCP tasks run in the background in an Agent SDK session? TypeScript.**

They can, starting with version 0.3.319 of the Claude Agent SDK for TypeScript, which added MCP (Model Context Protocol) task support in SDK sessions. Two conditions must both hold: the environment variable `CLAUDE_AUTO_BACKGROUND_TASKS=1` is set, and the session uses streaming input. When they do, an MCP task runs in the background, and you can recognize it by its `task_type`, which is `"mcp_task"`.

Check your provider before building on it. The 0.3.319 release excluded Bedrock, Vertex and Foundry, so MCP task support was not available in sessions on those three platforms.